**My export of skill usage seems to be missing skills. Doesn't one call return everything?**

A single call may return just one page. The Claude Enterprise Get Skill Usage endpoint (`GET /v1/organizations/analytics/skills`) uses cursor-based pagination, and its response has two top-level fields. The `data` array holds the skill rows, sorted by skill name. The `next_page` field is a cursor for the following page, and it is null once no more results remain. If your export stopped while `next_page` still held a string, there were rows left to fetch. The cursor is opaque, so treat it as a token and do not try to parse or construct it. Responses that use `group_by[]` paginate through `next_page` in the same way.